**Freezing `system` and `tools` for a Claude Fable 5.2 session**

`system` and `tools` are the Messages API fields for the system prompt and tool definitions, and on Claude Fable 5.2 both should be fixed at session start. Every thinking block is valid only against the `system`, `tools` and messages that preceded it, so history has to be append-only: new messages are added and old ones are left alone. Changes needed later travel in `role: "system"` messages, on platforms where mid-conversation system messages are available. Context is trimmed on the server, through compaction or context editing.